While debugging, an integration engineer pasted a request header, a long hex value and a file path into the chat. In the preview of his bug report, those strings look different, and he wants to know why.

The `tres-request-skill-update` skill of the TRES Finance plugin for Claude Code tells Claude to apply a redaction pass to every message before including it in the conversation excerpt sent with feedback. There are four rules:

- Text matching `Bearer [A-Za-z0-9._\-]{20,}` becomes `Bearer [REDACTED]`.
- Standalone 64-character hex strings become `[REDACTED_HEX]`.
- File paths matching `/Users/<name>/` or `/home/<name>/` become `/Users/[REDACTED]/`.
- Any apparent BIP-39 mnemonic phrases, described as 12–24 dictionary words, are removed.

Both path forms map to the same replacement, so his `/home/<name>/` path shows up as `/Users/[REDACTED]/`.